**Q: Our team uses Claude Code on a Team plan. My understanding is that getting the 1M context window with Opus 4.6 means relying on extra usage. Was that still true in version 2.1.75?**

No, that requirement ended with that release. Claude Code 2.1.75 made the 1M context window for Opus 4.6 available by default on three plans: Max, Team and Enterprise. Your understanding matches how things worked before 2.1.75, when the 1M window for Opus 4.6 required extra usage. The release note covers Opus 4.6 specifically and names only those three plans, and Team is one of them.